A video editor who also scripts her own tools has a long upload running on her Windows PC. She wants to install a command sandbox now, but not if it means signing out or cutting her own connection.

Installing Anthropic Sandbox Runtime (srt) with `npx @anthropic-ai/sandbox-runtime windows-install` requires no logout. Its network filters, built on the Windows Filtering Platform (WFP), are installed machine-wide, but they key on the SID, the security identifier, of the dedicated `srt-sandbox` account that sandboxed commands run under. Her own account is a different principal. Her network, the machine's services and every other principal are unaffected. The install does show one UAC prompt, and Windows support in srt is alpha.